**I expected token counting on Bedrock to go through the Anthropic SDK like my message calls do. Where is it supposed to go?**

It goes through AWS. For Claude on Amazon Bedrock's `bedrock-runtime` endpoint, token counting is provided by Amazon Bedrock's own `CountTokens` API, and you call that API with an AWS SDK. Boto3 is one example of an AWS SDK, for Python.

Check your model before you build on it, because only select models support token counting on `bedrock-runtime`. A project that sends its messages through an Anthropic SDK therefore needs an AWS SDK alongside it for the `CountTokens` call. AWS describes the API at https://docs.aws.amazon.com/bedrock/latest/userguide/count-tokens.html.